CodeRabbit, a code review platform powered by Claude and sold through the Claude Marketplace, makes understanding of a codebase available in Slack. The work that this covers runs from planning, review and ticket triaging to incident response. Team members get that code intelligence within their workflow and do not have to switch tools.